# How to prepare a storage bucket for Enterprise Frontier Safeguards

Customer-owned storage for Enterprise Frontier Safeguards (EFS, in beta on Claude Platform) is a bucket in your own cloud account. Work through these steps in order.

1. **Pick the cloud account and region before setup starts.** Amazon S3 and Google Cloud Storage are the two options, each in a supported region. For S3, Anthropic recommends `us-east-1`.
2. **Request any AWS exception early.** If your AWS organization uses resource control policies (RCPs) to block outside accounts, Anthropic's AWS account needs an exception.
3. **Budget for cloud charges.** EFS carries no charge from Anthropic. Your cloud provider bills for storage, reads, writes and key operations, along with any network transfer that applies. Anthropic's reads and writes to the bucket come from its own regions, which can change the transfer portion of the bill.
4. **Dedicate the bucket.** Plan on using it with one Anthropic organization only.
5. **Have a cloud admin run the setup file.** The file comes from the Claude Console. It creates the bucket and a key and gives Anthropic access.
6. **Hand over to an Organization Admin.** In the Claude Console, this person connects the bucket, turns EFS on for each workspace and attaches a key if there is one.
7. **Line up reviewers** to review Safety Cases afterward.

You can later move to a different bucket or stop using yours, although stopping takes the workspace off EFS. One side effect can outlast either change: using customer-owned storage can permanently turn on Access Transparency, which records Anthropic personnel access to the data it covers.